**Do Agent Skills always get injected into the main conversation? I've heard of running them separately and assumed every client does that now.**

Both routes exist, but separate execution isn't universal. It's called subagent delegation, an optional, advanced pattern that only some clients support. Rather than adding the skill's instructions to the main conversation, the client runs the skill in a separate subagent session. That subagent is given the skill instructions, carries out the task, and sends a summary of its work back to the main conversation.

The pattern is useful when a skill's workflow is complex enough to benefit from a dedicated, focused session.